A logistics coordinator refreshes a shipment count from Snowflake many times a day with the same query. Before an important call she wants to be sure the number is freshly computed, and she is curious why repeats have cost nothing.

The result cache explains the cost. The Snowflake SQL API v2 reference in the snowflake-api skill of Anthropic's claude-tag-plugins repository says identical queries from the same role hit the result cache for free, using no warehouse time.

The session parameter `USE_CACHED_RESULT` controls this and defaults to `"true"`. Setting it to `"false"` bypasses the cache when fresh data is needed. Like every session parameter, it is passed as a string in the request's `parameters` object:

```json
"parameters": { "USE_CACHED_RESULT": "false" }
```